**Q: Am I correct that the tests for the commerce-agents scheduled digest use a fake client, and aren't kept in the same folder as the script?**

Correct on both points. In Anthropic's commerce-agents repository, the scheduled digest is the unattended merchant digest run by `merchant-agent/managed-agents/scheduled-digest/run_morning_digest.py`. Its tests are in a different directory, at `merchant-agent/runtime-messages-api/tests/test_scheduled_digest.py`. The script's agent turn runs on `merchant_agent_runtime`, the Messages API runtime, and the test file sits under `runtime-messages-api`.

That test file runs `run_digest` against `commerce_common.testing.FakeClient`. Anyone looking for test coverage of the digest should open that file rather than search the `scheduled-digest/` folder.